**Setting the dictation language with `/config`**

`/config` is the Claude Code command where you change the language used for voice dictation, the feature that transcribes your speech into the prompt input. The dictation language defaults to English. Anyone dictating in another language should set that language in `/config` first, before recording. Running `/voice` to turn dictation on prints the active language, as in this output:

```
/voice
Turned on voice mode (hold). Hold space to record. Dictation language: en (/config to change).
```